Sessions that sit in the queue of a healthy-looking Claude Code self-hosted environment (public beta for Team and Enterprise plans) are a reason to see whether the supervisor keeps restarting the runner. A runner can register first and then fail in a later startup step, for instance `--configure-git` or credential setup for the Anthropic git proxy. The process is gone, yet the environment may keep it listed for a few minutes, which is why the Cloud environments page can still read **Healthy**.